**STS tokens or projected tokens for Claude API access on EKS: what's the trade-off?**

*Half our code runs in pods, the rest on Lambda.*

Pods have a shortcut. With Workload Identity Federation, a workload in an EKS pod can skip the STS call: Kubernetes projects an OIDC-compatible service-account token into the pod, and the Anthropic SDK reads it from a file path. The mechanism is the one used for federation with Kubernetes generally, and it takes two fewer AWS configuration steps than the STS path.

The limits are that it works only inside a pod, and it requires an EKS cluster with an IAM OIDC provider enabled plus `kubectl` access to that cluster. Your Lambda functions therefore need STS `GetWebIdentityToken`, the recommended path, which also covers EKS.